**Q: In the Linear × Claude Managed Agents bridge quickstart, I don't have to copy the agent and environment IDs into `.env` myself, correct?**

Correct. In this quickstart (`managed-agents/linear` in anthropics/claude-quickstarts), you authenticate with Anthropic's `ant` CLI and then apply the agent and environment definitions:

```bash
ant auth login    # or export ANTHROPIC_API_KEY
ant apply agents environments
```

Exporting `ANTHROPIC_API_KEY` can take the place of `ant auth login`. The `ant apply agents environments` command creates both the agent and the environment, and it writes their IDs to a lockfile named `claude-lock.json`. The bridge, the server that relays Linear @mentions to the agent, reads that file at startup. There is nothing to paste into `.env` for those two IDs.